The `type` field of `tool_info` in an Inference hooks tool call frame (Claude Enterprise only) has four defined values:

- `"platform"`: run by the Claude API while it serves the request.
- `"application"`: run by Anthropic within the application that made the request.
- `"third_party"`: hosted on a server Anthropic knows of, such as a connector or MCP server, with no implication of vetting.
- `"client"`: anything else, usually run by the application calling Claude.

More values may be introduced. For an unfamiliar one, the AI security server should answer with a verdict instead of an error and expect no accompanying fields.